# Choosing between the Zoom Meeting SDK and the Zoom Video SDK

The partner-built Zoom plugin for Claude, kept in Anthropic's knowledge-work-plugins GitHub repository, includes a use-case guide on custom video. That guide covers fully branded video applications built with the Zoom Video SDK, in which the developer supplies the UI, branding and user experience while Zoom's infrastructure powers the video. It names **zoom-video-sdk** as the primary skill needed. Two decisions follow from the guide's tables.

## First decision: which SDK

- **Whose interface should users see?** The Meeting SDK presents Zoom's UI. The Video SDK presents your custom UI.
- **Whose brand appears?** Zoom branding comes with the Meeting SDK, and your own branding comes with the Video SDK.
- **What are users joining?** A Meeting SDK app delivers Zoom meetings, whereas a Video SDK app delivers video sessions.
- **How many features do you need?** The Meeting SDK has full Zoom features. The Video SDK has core video features only.

Choosing the Video SDK therefore trades the full feature set for control of look and brand.

## Second decision: which platform

The guide lists five Video SDK platforms:

- Choose **Web** for browser-based custom video. The linked guide is `video-sdk/SKILL.md`.
- Choose **Linux** for headless bots and raw media capture/injection. The linked guide is `video-sdk/linux/linux.md`.
- Choose **iOS** for custom video on iPhone/iPad.
- Choose **Android** for custom video on Android.
- Choose **Desktop** for custom desktop video apps.

Web and Linux are the only two entries with a linked guide. The iOS, Android and Desktop rows have none.